User profile endpoints (`/v1/user_profiles`), which register end customers for request attribution, don't exist on Amazon Bedrock, Vertex AI or Microsoft Foundry. Claude requests on those platforms can nonetheless carry a profile ID. The profile is created in a Claude API organization or, for Bedrock and Vertex AI, alternatively in one on Claude Platform on AWS. The AWS account, Google Cloud project or organization holding the Foundry resource is linked to that organization before any ID is sent. Foundry supports this only for deployments hosted on Anthropic, and Bedrock only on the models and endpoints that take the ID.